**Self-test: Anthropic SDKs and beta Managed Agents bindings**

Answer each item before reading the solution. All items concern Anthropic's SDKs for Claude Platform and their beta support for Managed Agents.

**1. Name every Anthropic SDK repository.**
All eight live under `github.com/anthropics/`: `anthropic-sdk-python`, `anthropic-sdk-typescript`, `anthropic-sdk-java`, `anthropic-sdk-go`, `anthropic-sdk-ruby`, `anthropic-sdk-csharp`, `anthropic-sdk-php` and `anthropic-sdk-rust`. They serve Python, TypeScript, Java, Go, Ruby, C#, PHP and Rust, in that order.

**2. Match each expression to its languages.**

```
A  client.beta.agents
B  client.beta().agents()
C  client.Beta.Agents
D  $client->beta->agents
```

A belongs to Python, TypeScript and Ruby. B, with its method calls, belongs to Java and Rust. C is Go, and D is PHP.

**3. A Python developer wants the sessions namespace. What is it?**
It is `client.beta.sessions`, and TypeScript and Ruby developers write the same thing.

**4. Where does a Rust developer find method signatures?**
The Rust SDK repository lists them in `api.md`.

**5. You see a type whose name begins with `BetaManagedAgents`. What is it, and which SDKs name types this way?**
It is a Managed Agents type. The `BetaManagedAgents*` prefix appears in the Java, Go, C#, PHP and Rust SDKs. In Go it marks event types, for example, and in PHP it marks params.

**6. True or false: the C# SDK repository is called `anthropic-sdk-csharp`, and the SDK comes as a NuGet package.**
True on both counts.